**Adding a smarter Claude model as a consultant can only improve results, can't it?**

It isn't automatic. On the Claude Platform this pattern is called an advisor, and it can help only when your lower-cost model consults it. A hard decision that the model makes without asking gets no benefit from the advisor. The pattern is worth trying in one situation: the lower-cost model stalls only on hard decisions. Take two measurements before adopting it. First, price the advisor's model doing the work alone at low effort, which shows you what the single-model option costs. Second, measure the consult rate, meaning how often the lower-cost model actually asks for advice.